# Exercise: match each feature request to a Claude API tool

A product team building a procurement assistant on the Messages API collected seven requests. Name the tool for each before reading the answers. A server tool runs on Anthropic's infrastructure, and a client tool runs in your application.

1. Report supplier news published after the model's knowledge cutoff, and show where it came from.
2. Read a whole PDF price list that the buyer specifies.
3. Analyze the prices and produce a file.
4. Reach a vendor's remote Model Context Protocol (MCP) server.
5. Cope with a catalog of several thousand tools.
6. Let a fast model get help from a more capable one partway through an answer.
7. Click through a supplier portal, then operate a desktop purchasing program.

**Answers**

1. Web search tool (server). It searches the web and cites its sources.
2. Web fetch tool (server). It returns the full content of specified webpages and PDF documents.
3. Code execution tool (server). Python and Bash code runs in a sandboxed container.
4. MCP connector. It connects from the Messages API, so a separate MCP client is unnecessary.
5. Tool search tool (server). Tools are discovered and loaded on demand.
6. Advisor tool (server). The faster executor model consults a higher-intelligence advisor model mid-generation.
7. Two Anthropic-schema client tools, whose calls your application runs. The browser use tool navigates, reads and interacts with webpages in your own browser environment. The computer use tool takes screenshots and drives the mouse and keyboard on a desktop.